Jane Street's internal evaluations grade an AI agent's work on quality, accuracy and trustworthiness, measured against work that the firm's own engineers have already done. Anthropic's case study on the trading firm says model capability climbed quickly on them. Models that once passed just 1% of the tests eventually outgrew them, which led Jane Street to build a harder agentic coding evaluation.